Planning how to separate eligible traffic, and speaking with the Anthropic account team, must precede the first cloud account link for one group of companies. These companies should hold off on linking any account in the Verification Portal until they have done both. The group is those that offer their end customers zero data retention, abbreviated ZDR.